**Which repositories did an agent proxy profile gain or lose?**

After an edit to a Claude Code agent proxy profile, a reusable access-policy bundle, the Claude Compliance API feed (`GET /v1/compliance/activities`) reports both the difference and the new total for GitHub write access. Repositories newly readable and writable are listed by owner/name in `repos_added`; those that lost write access are in `repos_removed`. Neither list exceeds 100 entries, so a large change can be only partly listed, which `repos_truncated` signals. The post-change read-and-write total is `repo_count`. All of them belong to `github_access_changes` on `ccr_agent_proxy_profile_updated`.